**Q: Is there a way to keep rarely used tool definitions out of context on the Claude API without breaking a running conversation?**

Yes: declare the tools up front with `defer_loading` and use tool search, so a definition loads only when it is needed. That form of deferral stays valid for a conversation in flight. Editing the `tools` field partway through is different. It restarts the prompt cache, and on Claude models that run the preserved-thinking check (a check for edits to the conversation as sent) it invalidates the thinking blocks already in the history. Keep the size threshold in mind as well: tool search pays off once your schemas run past roughly 10K tokens, and below that the search step is overhead.